**The validation report for my uploaded zip shows a `commit_sha`. Can I treat that as proof of which commit was checked? And why is `ref` empty?**

Don't treat it as proof. When you upload a `.zip` to Validate Plugin Marketplace Archive (`POST /v1/organizations/plugin_marketplaces/validate_archive`, Plugins API, Claude Enterprise organizations only), `commit_sha` is the full SHA recorded in the archive's comment, as a Git host's download writes it. That value is not verified. If the comment records no commit, `commit_sha` is null.

The `ref` field names the branch that was read when a repository is validated. For an uploaded archive it is null, so the empty value you see is normal.